# Sponsor checklist for an MCP SEP

In the Model Context Protocol (MCP) project, a SEP is a numbered proposal kept as a markdown file and reviewed in a pull request. SEP-1850, accepted on 2025-11-28, defined a Sponsor as a Core Maintainer or Maintainer who champions a SEP through the review process. The checklist below groups the duties as SEP-1850 set them out; that SEP is a historical record and does not track later changes.

**While the proposal is taking shape**

- Review the proposal and give the author constructive feedback.
- Request changes that follow from community input.
- Confirm that quality standards are met before the proposal advances.

**Whenever the status changes**

- Check that the `Status` field in the SEP markdown file is accurate.
- Apply the matching PR label so that labels and file status agree.
- Announce the change in a PR comment.

**When the proposal is ready**

- Start formal review by moving the SEP from `Draft` to `In-Review`.
- Raise it to the Core Maintainers, making sure that it is presented at the Core Maintainer meeting and that both the author and the sponsor present.

**Before the last transition**

- Follow the progress of implementation work. Reference implementations must be tracked through linked pull requests or issues.
- Hold the SEP back from `Final` until the reference implementations are complete.

A single status change therefore touches three places: the field in the file, the label on the pull request and the comment thread.